**peer-video-state-change, user-added and user-removed**

`peer-video-state-change`, `user-added` and `user-removed` are the key events of the Zoom Video SDK for Web, as named by the Zoom plugin's video-sdk/web skill. The SDK is event-driven, and the skill states that an app must listen for events in order to render participant videos. Its guide to the required events is `examples/event-handling.md`, and the full list of event types is kept in `references/events-reference.md`.